**Q: Our team has used data contracts for a while now. What does Collibra's MCP server offer for them if we add the plugin to Claude?**

Working with data contracts is one of the capabilities that Collibra's Claude marketplace listing names for its MCP server, which connects AI assistants to an enterprise data intelligence platform. Four listed tools concern data contracts:

```
init_data_contract
list_data_contract
pull_data_contract_manifest
push_data_contract_manifest
```

Two of them form a pull and push pair that refers to a data contract manifest, and the other two begin with `init` and `list`. Note that `list_data_contract` is spelled in the singular.